**Filling in a support matrix: one Bedrock row or two?**

*Building a table of Claude tracing support for our wiki. Is "Amazon Bedrock (bedrock-runtime)" a duplicate of "Amazon Bedrock", or does it need different values?*

Give them two rows with the same values. Amazon Bedrock and Amazon Bedrock (bedrock-runtime) appear as separate platforms, but their OpenTelemetry support is identical. In both rows, mark the Messages API as "Available" on all models, and mark Managed Agents as not listed. If your table has an AWS grouping, the row that differs is Claude Platform on AWS, where OpenTelemetry covers the Messages API and Managed Agents, each on all models.